**What all Claude Code spans have in common**

Whether a span in a Claude Code trace covers a user turn, a model request, or a tool call, two things are always on it. The first is the set of standard attributes of Claude Code telemetry. The second is an attribute that matches the span's name, so the kind of span can be read from its attributes as well. In this beta tracing feature, that attribute is called `span.type`.